A team running a product-description generator for an online shop wants faster responses from the Claude API. Each description is one short request and one reply. Someone proposes the feature that stops re-sending conversation history.

That feature, a message thread, would not help here. It lets calls after a conversation's first send only new messages, so a one-call task has nothing for it to remove. For the same reason it can't move a wait measured on a task's first call, such as the delay before a chat's opening reply. It also can't help code that rebuilds history, because threads suit a history that only grows by appending.

Even in multi-turn use, short prompts leave little to omit, and the expected measurement result is "can't tell". The shop's team should skip the thread and look for latency gains elsewhere in the request.